Sound editors at an audiobook publisher want an agent that renames and checks chapter files. Their developer sees two possible homes for the agent's commands: a sandbox that someone else sets up, or the studio workstation that already has the audio utilities installed. Claude Managed Agents supports both.

In the first option, Anthropic provisions a sandboxed container for each session, a session being one run of the agent. The agent's tools execute inside that container, and the publisher operates no machine for them.

In the second option, the environment is `self_hosted`, and the tools execute on the developer's own worker, here the studio workstation.

The choice belongs to the environment config, the reusable object that describes the sandbox. The agent config, with its tools, skills, model and system prompt, is supplied separately. Anthropic runs the agent loop.